**Two, three or four cache segments reused: a help desk example with Claude**

A help desk bot on the Claude Messages API caches its tools, instructions, knowledge base articles and chat as separate segments. When a customer simply adds another message, all four are reused. If a different conversation is sent with identical tools, instructions and articles, three carry over. Publishing revised articles cuts reuse to two, the tools and the instructions. These outcomes come from the four-breakpoint prompt caching pattern, in which a `cache_control` marker closes each segment.